Claude for Excel is not currently eligible for zero data retention (ZDR). ZDR is Anthropic's arrangement that prevents customer prompts and responses from being stored at rest after the API response is returned, except where needed to comply with law or combat misuse. Work done in Claude for Excel is not supported under that arrangement at present.